A developer running `claude-haiku-5-5` or `claude-sonnet-4-6` on the Claude API can have older messages summarized without halting the chat. So can one running `claude-sonnet-5`, `claude-sonnet-5-5`, `claude-sonnet-5-6`, `claude-opus-4-6`, `claude-opus-4-7`, `claude-opus-4-8`, `claude-opus-5`, `claude-opus-5-5`, `claude-opus-5-6`, `claude-fable-5`, `claude-fable-5-1`, `claude-fable-5-2`, `claude-mythos-preview`, `claude-mythos-5`, `claude-mythos-5-1` or `claude-mythos-5-2`. These eighteen are the models that support the beta feature named background compaction. Not every one of them is offered for it on Amazon Bedrock.